**Up to 10 GCP projects or AWS accounts for a CVP application**

Ten is the maximum number of GCP projects or AWS accounts that an applicant can link when requesting access through a cloud provider. Anthropic needs to confirm that the person applying is an admin, so the linking step has that person run a CLI command. The prompt to do this appears after signing in with an Anthropic account to the Verification Portal, the site for applying to the Cyber Verification Program (CVP).